**How to draw on meeting video with the Layers API**

The in-meeting apps guide in the partner-built Zoom plugin (GitHub repository anthropics/knowledge-work-plugins) includes an example of a Zoom App, meaning an app that runs inside the Zoom client during a meeting, that uses the Layers API to create an immersive experience. The example proceeds in four steps.

First, import `zoomSdk` from `@zoom/appssdk` and declare the two capabilities the app needs, `runRenderingContext` and `clearRenderingContext`. Second, enter Layers mode by calling `runRenderingContext` with the `immersive` view. Third, get a 2D context from an HTML canvas and draw on the video layer. Fourth, leave Layers mode with `clearRenderingContext`.

```javascript
import zoomSdk from '@zoom/appssdk';

await zoomSdk.config({
  capabilities: ['runRenderingContext', 'clearRenderingContext']
});

await zoomSdk.runRenderingContext({
  view: 'immersive'
});

const canvas = document.getElementById('layers-canvas');
const ctx = canvas.getContext('2d');

function drawNameLabel(participant, x, y) {
  ctx.fillStyle = 'rgba(0, 0, 0, 0.7)';
  ctx.fillRect(x, y - 25, 150, 25);
  ctx.fillStyle = 'white';
  ctx.font = '14px Arial';
  ctx.fillText(participant.name, x + 5, y - 8);
}

async function exitLayers() {
  await zoomSdk.clearRenderingContext();
}
```

The `drawNameLabel` function shows the drawing step in practice. It paints a semi-transparent black rectangle with `fillRect`, 150 wide and 25 high, then writes the participant's name over it in white 14px Arial with `fillText`. The same canvas can carry decorative effects as well: the guide names confetti, borders and icons, all of which overlay on top of the video.